**The two lifetimes of an Amazon Bedrock API key**

An Amazon Bedrock API key is AWS's name for a bearer token: a value that a client sends so that it does not have to sign requests with AWS credentials. Claude in Amazon Bedrock, which serves the Messages API on the `bedrock-mantle` endpoint, accepts these tokens as the least preferred of its three authentication paths. They are intended for software that is unable to sign. Tokens come in a short-term and a long-term type, which differ in when they end and in whose permissions they carry.

Two clocks limit a short-term token. One is a cap of 12 hours, and the other is the AWS session that generated the token. The token ends at whichever limit arrives first. If the generating session has three hours left, for example, the token has no more than three hours. Its permissions are those of the IAM identity that generated it, and it works in a single AWS region, the one where it was generated.

A long-term token belongs to an IAM user and carries that user's permissions. Its limit is an expiration date: it lasts until that date, and without one it never expires. AWS recommends this type only for exploration.

When the caller is the Anthropic client SDK, the token is supplied through an environment variable named `AWS_BEARER_TOKEN_BEDROCK`:

```bash
export AWS_BEARER_TOKEN_BEDROCK="<token>"
```